**What's a system-role entry in the middle of a Claude API conversation actually for? And whose voice is it, mine or the end user's?**

It speaks for you, the operator of the application. On models that support mid-conversation system messages, an entry with `role: "system"` inside `messages` carries operator authority. It suits two typical jobs: injecting state that your application learns once the conversation is under way, and switching modes. A mode switch looks like this:

```python
{"role": "system", "content": "Terse mode enabled - keep responses under 40 words."}
```

A model without the feature answers with a 400. The entry is never allowed as `messages[0]`. It goes after a user message, or after an `assistant` message ending in server-tool use, and is either last or followed by an `assistant` turn.